**I came across a file called macos-reference-map.md in the Zoom plugin for Claude. What is it, and where does its information come from?**

That file is the macOS Reference Map, a reference file in the Meeting SDK macOS skill of the partner-built Zoom plugin. It lives in the anthropics/knowledge-work-plugins repository on GitHub, at `partner-built/zoom-plugin/skills/meeting-sdk/macos/references/macos-reference-map.md`. The plugin itself helps plan, build and debug Zoom integrations.

The map indexes two Zoom sources. One is the Meeting SDK macOS documentation at https://developers.zoom.us/docs/meeting-sdk/macos/. The other is the API reference for the same SDK at https://marketplacefront.zoom.us/sdk/meeting/macos/annotated.html. Besides those two links, the file gives page counts, key entry pages, notable API areas and signs of change to watch.